Removing a single plugin with `DELETE /v1/organizations/plugins/{plugin_id}` in the Claude Enterprise Plugins API, or deleting it by itself in claude.ai, yields `claude_plugin_deleted` on the Compliance API Activity Feed. The picture changes when plugins vanish because their whole marketplace was deleted in claude.ai. None of them gets an individual entry, and the only record is one `marketplace_deleted` event.